# Three Claude Tag list endpoints compared

Anthropic's beta API lists the Slack channels, Slack workspaces and Bundles of Claude Tag. A Bundle is a named object that can hold Plugins, repositories, credentials and domains. All three lists are ordered newest first by `created_at`.

| Endpoint | Path | Lists |
|---|---|---|
| List Slack Channels | `GET /v1/organizations/claude_tag/slack_channels` | Set-up channels of one Slack workspace |
| List Slack Workspaces | `GET /v1/organizations/claude_tag/slack_workspaces` | Set-up workspaces the organization owns |
| List Bundles | `GET /v1/organizations/claude_tag/bundles` | The organization's Bundles |

**Omissions.** A channel that is not set up is absent, since Slack holds the full list of a workspace's channels. A Bundle that Claude Tag manages for itself is absent from List Bundles.

**Single lookups.** Adding `slack_channel_id` to the channel list looks one channel up by its Slack identifiers, and `limit` and `page` are then ignored. Passing `slack_workspace_id` to the workspace list finds one workspace by its Slack identifier. In each case `data` holds the match, or is empty when it is not set up.

**Slack Enterprise Grid.** On the channel list, a workspace that the organization owns only through a Grid returns 404 until it is set up. On the workspace list, a workspace of a Grid the organization has connected likewise returns 404 until set up.

**Inheritance.** On the two Slack lists, `include_inherited=true` makes each item's `settings` show what applies in it. A settings level that could not be read produces a 503, and a `page` cursor works only with the `include_inherited` value it came from.